**What `f` does with other recommendation rows in Claude Code's `/usage`**

The `f` fix shortcut in `/usage` (Claude Code v2.1.305 or later; recommendations on Pro, Max, Ultra, Team, and Enterprise plans) handles only some of the rows that end in neither an `/effort` command nor `run` plus a command. An example of this shape:

```text
25%  Trim ~/code/api/CLAUDE.md · 49k tokens per request
```

For some such rows, Claude gets a step in the single prompt that `f` sends. For the rest, nothing happens. If Claude shows you no change for a row, follow that recommendation yourself.